**Q: I put `"CLAUDE_CONFIG_DIR": "~/.claude-work"` in my Claude Code settings `env` block and it isn't resolving to my home folder. `$HOME` didn't work either. What's wrong?**

No shell processes the values in a settings file's `env` block. Claude Code copies them into its environment exactly as written, so `~` and `$HOME` remain literal text and are never expanded. Any variable that takes a path needs the absolute path spelled out:

```json
{
  "env": {
    "CLAUDE_CONFIG_DIR": "/home/you/.claude-work"
  }
}
```

Check which file holds the entry, too. `CLAUDE_CONFIG_DIR` is among the variables that project settings (`.claude/settings.json`) and local settings (`.claude/settings.local.json`) can't set.